# Developer diary: an afternoon with a chart-drawing MCP server

**14:00.** Today's aim is a chart from `claude-opus-5-6` using the Python SDK and the MCP connector, the beta that lets the Claude Messages API call remote Model Context Protocol servers.

**14:10.** First question: do I trust this server? Its images go to Claude ahead of any inspection by my code, and words inside a picture can be crafted to steer the model. That is indirect prompt injection, and the precaution is to connect trusted servers only. My team runs this one, so I went ahead.

**14:25.** The server wants OAuth. With Node.js installed, I ran `npx @modelcontextprotocol/inspector` to get a token for testing. **Transport type** offers **SSE** and **Streamable HTTP**, and I chose SSE. After entering the URL I clicked **Open Auth Settings**, then **Quick OAuth Flow**, and authorized.

**14:30.** Kept clicking **Continue** under **OAuth Flow Progress** until it read **Authentication complete**. The `access_token` value goes into `authorization_token`.

**14:45.** The call, with placeholders standing in for my URL and token:

```python
import anthropic

client = anthropic.Anthropic()

response = client.beta.messages.create(
    model="claude-opus-5-6",
    max_tokens=4096,
    betas=["mcp-client-2026-11-21"],
    mcp_servers=[
        {
            "type": "url",
            "url": "https://example-server.modelcontextprotocol.io/sse",
            "name": "example-mcp",
            "authorization_token": "YOUR_TOKEN",
        }
    ],
    tools=[{"type": "mcp_toolset", "mcp_server_name": "example-mcp"}],
    messages=[{"role": "user", "content": "Chart our revenue by quarter."}],
)
print(response)
```

**15:00.** Notes for next time: the method is `client.beta.messages.create`, the server entry needs `"type": "url"`, and `mcp_server_name` has to match the server's `name`. The image header is my only MCP beta header.